Runway Agent is the Claude-powered agent at the center of Runway Creative, an AI platform for generating and editing video, images and audio. Its work runs in three stages. It first turns a brief into a plan, then builds the assets, and finally assembles those assets into the finished piece.